Bug reports reach a small product team through chat messages and tickets. The engineering manager would like a coding agent to start working in the cloud from wherever the report lands, without tying up anyone's laptop.

Oz, Warp's cloud agent orchestration platform, is built for starting such runs. Anthropic's Warp case study, which described Oz as recently launched, says users can start cloud runs of popular coding agents, including the Warp Agent and Claude Code, directly from the terminal. Runs can also be triggered through first-party integrations with Slack, Linear and GitHub, or programmatically via API or SDK. For this team, a run could be triggered through the Slack or Linear integration, while an engineer already at the command line could start one from Warp's terminal.